**Enabling the Cyber Verification Program on Google Cloud Agent Platform**

Cyber Verification Program (CVP) access on Google Cloud Agent Platform is set up per project, in four steps:

1. In the Verification Portal, link the project under Linked accounts.
2. Under Programs, turn on the approved tier.
3. In Model Garden, open the Claude model and accept the Advanced AI Safety Addendum.
4. Turn on data sharing for each model and location in use. Call Google's `setPublisherModelConfig` API and set `dataSharingEnabledProvider` to `ANTHROPIC`.

Every additional project needs the same steps.